Halfway through a catalog launch, a retail brand manager learns that one review step is no longer needed and that another asset has no sign-off process at all. She wants to check where things stand, fix the steps and start a new review from Claude. For approval workflows, the Adobe Workfront plugin in the Claude marketplace lists four tools. Their names show how they line up with her needs. `approvals_get_approval_info` gets information about an approval. `approvals_create_or_update_approval_workflow` covers both setting up a workflow and changing one. `approvals_create_approval_from_template` starts an approval from a template, and `approvals_delete_approval_stage` removes a stage. The last of these matches the unneeded review step, while the asset with no process calls for one of the two tools with `create` in the name.